**When the MCP server and the authorization server live on different hosts**

A remote MCP server used in Claude does not have to share a host with the authorization server that signs its users in. The two can be separate because Claude does not rely on them being in the same place: it reads a document describing the MCP server and takes the authorization server's location from there. RFC 9728 defines that document, and it is called protected resource metadata. Reading it is the step by which Claude finds the authorization server for an OAuth connector.